**Same host, same Idira SWA trust domain, so my existing Anthropic federation rule should carry over when I drop spiffe-helper for an in-code fetch, right?**

Not necessarily. Idira Secure Workload Access (SWA) identifies whichever process asks for the JWT-SVID, the short-lived token that carries a SPIFFE ID. In the file-based setup, SWA identifies spiffe-helper itself. With a token provider, which is a function the Anthropic SDK calls to fetch the JWT-SVID from the SWA Agent, the ID that counts is your workload's own, and it can differ from spiffe-helper's.

Your Workload Identity Federation rule must match the workload's SPIFFE ID, so compare it with the rule's `subject_prefix` before switching. A mismatch appears as a `401` `authentication_error`, with the reason `match_subject_prefix` on the **Authentication events** tab in the Claude Console.